**Detecting a mid-run model swap in a subagent**

A subagent that changes models during its run leaves an ordered record of them in its TypeScript Agent SDK result, starting with Claude Code v2.1.212. A run that moves from one model to a second and then returns to the first shows the first model twice. With no swap, the record is omitted altogether. For a background task (`status: "async_launched"`), only the models used up to backgrounding are included. The `AgentOutput` field holding this list is `modelsUsed`.

```typescript
// out: AgentOutput
if (out.status === "completed" && out.modelsUsed) {
  console.log(out.modelsUsed.join(" -> "));
}
```